**The weekly follow-up sweep in Claude Tag**

A weekly sweep is a scheduled post in your own Claude Tag channel, the Slack channel that holds only you and Claude. Claude reads the commitments you forwarded or noted there and reports the unfinished ones. You schedule it with one Slack message:

```text
@Claude every Monday at 9am Pacific, read this channel and post one line per thing I said I'd do that isn't done yet, with how long it's been open. Check anything linked before calling it done. Keep listing each item until I mark it with a ✅.
```

Schedules run in UTC, so state the timezone in the message, as "Pacific" does here.